**`.git/hooks/pre-commit` for slash command validation**

The `.git/hooks/pre-commit` script in the command-development skill's testing-strategies reference (plugin-dev plugin) validates Claude Code command files before they are committed. It collects staged files matching `.claude/commands/*.md` and passes each to `./scripts/validate-command.sh`. With no changed commands it exits 0; the first file that fails validation makes it exit 1.

```bash
COMMANDS_CHANGED=$(git diff --cached --name-only | grep "\.claude/commands/.*\.md")

if [ -z "$COMMANDS_CHANGED" ]; then
  echo "No commands changed"
  exit 0
fi

for cmd in $COMMANDS_CHANGED; do
  echo "Checking: $cmd"

  if ! ./scripts/validate-command.sh "$cmd"; then
    echo "ERROR: Command validation failed: $cmd"
    exit 1
  fi
done
```